Claude Sheets puts a spreadsheet inside Claude, while Claude for Excel and Claude for Google Workspace bring Claude to the files you already keep in those apps. Claude Sheets, in beta on Pro, Max, Ultra, Team, and Enterprise plans, suits trackers, budgets, plans, and models that you and your team build and update with Claude. When a file has to stay in Excel or Google Sheets, use Claude for Excel or Claude for Google Workspace there. Importing the file into Claude Sheets and exporting it as .xlsx is also possible.